An associate has used tools that told her to "check with your GC" although she works at a law firm and has no such person. She wants her new assistant to name the right people when something should go higher.

The ai-governance-legal plugin in Anthropic's claude-for-legal repository handles this with one early question in its cold-start interview. It asks once for the practice setting and offers five answers:

- Solo / small firm (no hierarchy)
- Midsize / large firm
- In-house
- Government / legal aid / clinic
- My practice doesn't fit any of these

The answer feeds the governance team and escalation matrix, which every skill in the plugin checks before telling her to loop in someone above her. Asking early lets later questions about escalation and sign-off branch correctly, with escalation framed as either "consult" or "route for approval."